**Order of operations question: in Claude Code, does a mod's `tool.check` run before or after `PreToolUse` hooks? And where does auto mode fit?**

After them. `tool.check`, the mod event where Claude Code decides whether a tool call may run, fires once the `PreToolUse` hooks have run. It comes before each of these:

- the permission prompt
- auto mode's classifier
- a `PermissionRequest` hook

So by the time your `tool.check` hook is called, the `PreToolUse` hooks have finished, while the user hasn't been prompted, auto mode's classifier hasn't run, and no `PermissionRequest` hook has run. That position is what lets a mod approve or refuse the call before the user is asked. Note that there are `PreToolUse` hook decisions and permission rules that your hook's `allow` can't replace.